**Single-shot calls in the Claude Agent SDK**

A single-shot call is the form of Claude Agent SDK request in which the application hands `query()` one prompt string. Claude answers that prompt, and the call then ends. This form suits a single task, and a serverless function is an example of where it fits. It contrasts with streaming input, where the session stays open so that more messages can be sent while it runs.